**Decision guide: streaming choices for commerce agent tool calls**

Perceived latency, in Anthropic's September 2, 2026 guide to commerce agents, is the time a user feels until the screen does something. It is especially critical for consumer-facing agents, because transaction friction affects checkout rates and revenue. Two streaming decisions affect how long a user waits, and both involve the word "eager".

**Decision 1: buffered or token-level arguments?** This concerns presentation tools, which are UI components the model calls as tools, such as `present_products`.

- Keep the buffering if you want the server-side schema guarantee. Each top-level argument is held on the server for validation, so sub-components reach the client in steps even when streaming is on, and perceived latency is affected.
- Choose a token-level stream by adding this to the tool definition:

```
eager_input_streaming: true
```

The setting skips the buffering, and the schema guarantee goes with it. In Anthropic's evals reported in that guide, schema violations were very rare on Claude Sonnet-class models and up. The guide still says to wrap the call in a retry for the cases where one slips through.

**Decision 2: when to execute a tool call?** Tool arguments stream out of the model like any other tokens, so the harness need not wait for the whole response. With eager dispatch, it runs each call once that call's arguments are complete and processes it while other parallel tools or content blocks are still streaming.

- On the Claude Agent SDK, this is already the default.
- To get the most from it, prompt the model to emit its slowest call first.

The authors saw eager dispatch take multi-second gaps down to a few hundred milliseconds. The guide lists it among the ways to make tools faster and so cut end-to-end time.